**Which browser driver errors continue a run and which stop it**

The model reads the full, unredacted message of an exception thrown inside a browser toolset member, after which the run continues. Drivers built with the Anthropic Python SDK should word those messages as fixed phrases, free of URLs and paths, and must not forward `str(exc)`; the `download_failed.error` field needs the same care. This applies to `ToolError` and to other exceptions from members. A mistake in your own code or options is the exception to continuing: it propagates and halts the run as a `ToolsetUsageError`.